# Worked example: a Claude plugin that is denied, revised, and published

Marta belongs to a Claude Enterprise organization where an Owner has set **Publishing** to **Requires review**. She made a plugin in claude.ai that helps write release summaries and wants it in the organization's library.

**Monday.** Marta selects **Publish to org** and proposes **Installed by default** as the way the plugin installs for members. The other options were **Available to install** and **Required**. The plugin's page now shows the submission as waiting for review.

**Tuesday.** She fixes a typo in the plugin. The fix isn't in the request, because the version she submitted was frozen on Monday. The plugin's page would let her withdraw the submission while it waits, but she leaves it in place.

**Wednesday.** The Owner denies the request. The plugin's page shows the date of the denial and the reviewer's reason. **Publish to org** is available again, so Marta revises the plugin to address the reason and submits a new request, again proposing **Installed by default**.

**Thursday.** The reviewer changes her proposal to **Available to install**, which reviewers are allowed to do before approving, and approves. The page now shows the plugin as published.

**A month later.** Marta improves the plugin's wording. Colleagues who rely on the library copy don't have the improvement yet. Once a version is published, later edits reach the organization only when she publishes again.